**Q: I run Claude Code in auto mode with `sandbox.autoAllowBashIfSandboxed` set to `true`. I assumed that key approves my sandboxed commands there too. Does it?**

Not in Claude Code v2.1.345 and later. `sandbox.autoAllowBashIfSandboxed` normally lets most sandboxed Bash commands run without a permission prompt, but in those versions it doesn't approve commands while the permission mode is auto mode.

The key can still have an effect in one combination. If `permissions.blockReadsOutsideWorkingDirectories` is also on, `sandbox.autoAllowBashIfSandboxed` can change who reviews a command that reads outside your working directories: you, or the auto mode classifier. Keep that in mind before changing the key in a setup that has the read-blocking setting on.